**`file_uploaded` in Claude Enterprise audit logs**

`file_uploaded` is the Claude audit log event that records that a file has been uploaded. Its entity type is `file`, which stands for a file uploaded to Claude. Entity info in these logs consists of a `type`, a `uuid`, and a `name` and `metadata` when available; the `file` type has no metadata listed. The event was added on 2024-09-04, and audit logs are available for Enterprise organizations only.